Marcus, a platform lead, wrote deny rules in his repository's `.claude/` folder to keep Claude Code out of certain files, and added hooks beside them. His organization also pushes settings from its server. He assumes all of this guards a security scan that a developer launches from the terminal.

That assumption is wrong for the Claude Security plugin's `claude-security` shell command. The command skips the repository's `.claude/` settings and hooks, so the deny rules stored there have no effect on the scan. Inside the plugin's Linux sandbox, the organization's server-managed settings are also not applied.

Turning the sandbox off brings a different exposure. With `--no-sandbox`, which Windows requires, the scan runs in auto mode with the access of the user who started it. Marcus reviews the plugin's trust model before recommending the command.